The details to extract are the specific pieces of information that a developer wants a Claude legal summary to contain. Identifying them comes before building, and it leads to optimal results. The reason is that no document has a single correct summary. Without clear direction, Claude can find it difficult to determine what to include. For a sublease agreement, for instance, the chosen details might cover the parties involved along with term and rent.